**Why Claude's tool calls come back invalid, and how to prevent it**

Missing information is the usual cause when Claude calls a tool incorrectly through the Claude Messages API: the model wasn't told enough to use it. While you are developing, expand the `description` values in your tool definitions. If you also need every completed call to conform to the JSON Schema in `input_schema`, there is a feature for that purpose. It is called strict tool use, and you enable it by placing `"strict": true` in the tool's definition.